A genealogy service summarizes stacks of scanned parish records for historical societies, and each society covers its own Claude usage. The developer submits a weekend's records as one large asynchronous job. Every item comes back `errored`, and retrying with a society's credential is refused outright.

Both symptoms share a cause: linked billing, the Claude Platform OAuth beta through which a customer's Claude organization pays for your app's Claude API requests, can't be combined with Message Batches. A batched request that bills a customer produces an `errored` result of type `invalid_request_error`. A customer's access token sent to Message Batches gets `403 permission_error`.

Authenticate as your app's operator service account and bill the batched requests to yourself. An organization that Anthropic has limited to billing customers has no such option, because it can't use Message Batches. Behavior can change during the beta.